Late in the day, the developer of a scuba-dive logbook types a second return address into the Claude Console, hops to another tab, and tries to send the Claude-account login to Anthropic. Publishing doesn't go through.

Two Console conditions stop an OAuth app for Sign in with Claude (a beta service) from being published. One is unsaved work: the Console doesn't let you publish until changes on the app's tabs are saved, so the new redirect URI on the **Settings** tab needs a click on **Save changes**. The other is the workspace. A review can be sent only from the organization's default workspace, and the Console can't send it from another one. Once the edits are saved and the default workspace is selected, the developer clicks **Submit for review** on the app's page.